**Q: I'm new to the Lucid plugin for Claude. Am I right that something in it helps new documents follow company standards?**

That's right. The plugin, which creates content that teams can edit in Lucidchart and Lucidspark, includes a skill called `find-and-use-lucid-templates`. Its listing in the Claude marketplace describes it as "A guide for creating new documents." The guide covers how and when to use template documents, so that a new document aligns with four things: company standards, user preferences, best practices and stable formatting.